**Q: If `StartRecording()` returns true in the Zoom plugin's `RecordingManager`, then `IsRecording()` is true from that moment, yes?**

No. In this Zoom Video SDK cloud recording example for Windows, from Anthropic's knowledge-work-plugins repository, `IsRecording()` returns the `m_isRecording` flag, and a successful `startCloudRecording()` call does not set it. The flag becomes true only when the `RecordingStatus_Start` status arrives in `OnRecordingStatus()`:

```cpp
case RecordingStatus_Start:
    std::cout << "Recording started" << std::endl;
    m_isRecording = true;
    break;
```

Three things set it to false: a successful `stopCloudRecording()` call inside `StopRecording()`, the `RecordingStatus_Stop` status, and the `RecordingStatus_DiskFull` status. The `RecordingStatus_Pause` case leaves the flag unchanged.